**Answering a request for completion options in MCP**

When a client sends `completion/complete` under version 2026-07-28 of the Model Context Protocol (MCP), the server replies with an object that must carry a `resultType` string and a `completion` object shaped as `{ values: string[]; total?: number; hasMore?: boolean }`. The server may attach `_meta` (a `ResultMetaObject`) and may include keys beyond the ones the schema names. The schema calls this object `CompleteResult`.

```json
{
  "resultType": "complete",
  "completion": { "values": ["flask"] }
}
```